HubSpot, the customer platform company, reported productivity increases of up to 40% across its web development and content creation workflows. Its marketing team credited the gain in part to using Claude. The number rests on HubSpot's internal analysis of select implementations within specific departments through 2025. HubSpot's case study labels such metrics illustrative only and warns that results vary by configuration, usage and context.